**Q: I'm new to this. In my MCP client's settings, should each employee type in their company's identity provider URLs, or does that live somewhere else?**

With MCP's Enterprise-Managed Authorization extension, that is an administrator's job. A client supporting the extension must allow administrators to configure the endpoints of the enterprise identity provider (IdP), the system that employees sign in to with their corporate credentials. This is typically done through organization-level settings rather than per-user settings. It fits the purpose of the extension: the organization's IT or security team manages MCP server access in one place, instead of each employee authorizing each MCP server individually.